The developer of a grocery-delivery support bot writes a small in-house service that issues signed tokens for backend jobs. It stuffs each token with a long list of group memberships and omits the issue time. Before pointing it at the Claude API, the developer wants to know what a token must look like.

In Workload Identity Federation (WIF), that JWT is the `assertion` exchanged for an Anthropic access token, and it can be at most 16 KiB. A very long membership list may need trimming to fit.

Three claims are required. `sub` must be present. `iat` must be present and not in the future, so the missing issue time has to be added. `exp` must be present and in the future. Anthropic applies a 30-second leeway to `exp`, `nbf` and `iat`, which absorbs small clock differences. A server clock running minutes fast would stamp an `iat` beyond that leeway.